**If I have Claude move a meeting on my Google Calendar, that's silent, right? Nobody else hears about it?**

Don't count on that. When Claude adds, changes, or deletes an event through the Google Calendar connector, Google Calendar can send an email to that event's guests.

To avoid the email, tell Claude not to notify them. For example, you could write: "Move the budget review to Friday at 2 PM, and don't notify the guests." The same instruction is worth including when you ask Claude to create an event with guests or to delete one, since all three kinds of change can trigger the message.